Before a line of a legacy module is rewritten, Anthropic's Code Modernization plugin wants a person's explicit approval. What the person reviews is a plan naming the in-scope source files, laying out the target structure, listing the rules and behaviors to be implemented, describing the proof of equivalence, and raising ambiguities that only a human can decide. Claude is to use plan mode where available and hold off on all code until the go-ahead arrives. This checkpoint is the human gate of the `modernize-transform` command.